Up to 3 retries follow a Zoom webhook delivery that fails with a 5xx response from the receiving endpoint. Three is the maximum given, and the condition attached to it is the 5xx status. The figure is reported by the Zoom plugin for Claude, a partner-built plugin in Anthropic's `knowledge-work-plugins` GitHub repository, whose webhooks subscriptions reference lists it under the label "Retry behavior".